**Preparing a GKE cluster so gateway pods can carry Google credentials**

Before Claude apps gateway pods on GKE can inherit credentials from a Google service account, both the cluster and its node pools must have Workload Identity enabled. How much work that takes depends on the cluster type. Start with the cluster-level update, which sets the workload pool:

```bash
gcloud container clusters update <cluster> --region="$REGION" \
  --workload-pool="${PROJECT_ID}.svc.id.goog"
```

Autopilot handles the node side by default. On a Standard cluster, each pool that already exists also has to be switched to the `GKE_METADATA` setting:

```bash
gcloud container node-pools update <pool> --cluster=<cluster> \
  --region="$REGION" --workload-metadata=GKE_METADATA
```

Here `$REGION` is the deployment's region and `$PROJECT_ID` the Google Cloud project.